**Putting a ceiling on a credential that everyone shares**

When many developers send inference requests through one shared credential, an organization may want a maximum on what each person spends. The ceiling can be daily, weekly, or monthly, and it can be written for an individual developer, for a group, or for the entire organization. In the Claude apps gateway, this control is called spend limits. Caps are created by calling an admin API, and checking happens live as inference requests pass through the gateway.